**Q: I've tried the Excel and PDF skills with Claude. What does it mean when people talk about "custom" skills? Are those just settings for the same ones?**

They are a separate category. Excel, PowerPoint and PDF are pre-built skills that Anthropic provides. A custom skill is one that your organization creates itself: a package of specialized expertise that teaches Claude your own workflows, domain knowledge and best practices.

The difference is who supplies the knowledge. Anthropic's pre-built skills come ready-made, while a custom skill holds what is particular to your team, for example your brand guidelines or the way your analysts calculate financial ratios. You write it as a directory with a `SKILL.md` instructions file, and you can add scripts, templates and data files next to it.